Answering the same question for the twentieth time in a day tests a property manager's composure, and writing well is not a skill everyone has. Users of one Claude-powered messaging tool said it helped them through such challenging situations. That feedback was relayed in Anthropic's case study by Teddy Ho, Principal Product Manager at AppFolio, the real estate software company that offers the tool.